The pull request review crew in the anthropics/claude-quickstarts repository, a set of Claude agents that review code changes, delivers its result as one comment on the pull request. That comment carries a risk rating and a fix for each bug the crew has proven. The decision about what merges stays with a person. The crew itself never merges a pull request and never pushes to the author's branch.